The `headers_wo` map on `anthropic_beta_telemetry_destination`, which holds the request headers sent with every delivery to an OpenTelemetry destination in the Anthropic Terraform provider, has several size and format limits. It holds at most 20 headers. Names are at most 128 characters, and two names can't differ only in case. Values are printable ASCII, at most 4,096 characters, and can't begin or end with a space. Names and values together are at most 16,384 bytes.